A school's homework platform put its daily progress-summary agent on hold for a five-day holiday. Classes resume on Monday, and the developer worries that switching it back on will produce five summaries at once.

It will not. In Claude Managed Agents (beta, header `managed-agents-2026-04-01`), the recurring job is a scheduled deployment, which creates a session each time its cron schedule fires. Unpausing a paused deployment clears its `paused_reason` field and resumes from the next scheduled occurrence. Triggers missed during the pause are not backfilled.

The Python SDK call is:

```python
client.beta.deployments.unpause(deployment.id)
```

Over raw HTTP, send `POST /v1/deployments/{deployment_id}/unpause`.

The five holiday runs are therefore skipped, and the next session starts when the schedule next comes due. If teachers want a summary sooner than that, `client.beta.deployments.run(deployment.id)` creates a session immediately as a manual run.